Which leftovers can go straight back in, and which need a person to look at them? A theater ticketing site faces that choice after Claude writes show teasers in bulk and some requests come back without text.

The result types of the Message Batches API on Claude Platform answer it. In the Go SDK, an `anthropic.MessageBatchExpiredResult` means the request should be resubmitted. An `anthropic.MessageBatchErroredResult` carries the API error in `r.Error.Error`. When its `Type` is `"invalid_request_error"`, the request must be fixed before resubmitting, and `r.Error.Error.Message` holds the error's message for whoever fixes it.

Inside the loop over `client.Messages.Batches.ResultsStreaming`, the site sorts IDs into two lists:

```go
result := stream.Current()
switch r := result.Result.AsAny().(type) {
case anthropic.MessageBatchExpiredResult:
    resubmit = append(resubmit, result.CustomID)
case anthropic.MessageBatchErroredResult:
    fmt.Printf("[%s] %s: %s\n", result.CustomID, r.Error.Error.Type, r.Error.Error.Message)
    if r.Error.Error.Type == "invalid_request_error" {
        fixFirst = append(fixFirst, result.CustomID)
    }
}
```